**Our admin controls plugins and hasn't made the Human Resources one available. Does that block me from running the engagement survey analysis in Claude Cowork?**

No, you can skip the plugin step. In the "Engagement survey to action plan" workflow for Claude Cowork, the Human Resources plugin is optional, and the workflow's prompt works without it when an admin manages plugins and this one isn't available yet. What the plugin adds is a head start. It ships with `/org-planning` and other org-health skills that are already structured to cluster open text, weight by frequency, and draft an action plan. Those skills are a starting point, so add the plugin if you can and carry on with the prompt alone if you can't.